When a Claude Desktop app stops unexpectedly, the final few minutes of its usage counts can be lost. That is one example of why administrators of a third-party (Desktop 3P) deployment should read session and token numbers as approximations. The caution applies to the counts that usage analytics displays on the **Desktop usage** page of the Enterprise Admin Console.